Adding compliance to an AI system after deployment is expensive, and in some cases it cannot be done without rebuilding the system. Life sciences organizations also answer to governance frameworks that other industries never meet. From these two points Anthropic concludes that compliance belongs in the architecture from day one, advice it gives under "Regulatory alignment" in its Enterprise AI Transformation Guide for Life Sciences.